# Worked Example: The Week 17 Activation Narrative in Claude Cowork

A product manager has to explain a change in the activation funnel. She gathers her files in one folder on her machine, `Product / metrics / wk17`, and points Claude Cowork at it as the working folder:

```text
amplitude-activation-funnel-wk17.csv
looker-retention-by-plan.csv
changelog-apr.md
narrative-wk16.md
```

The funnel data is an Amplitude CSV export, and a Mixpanel export would serve too. The changelog is included because her team keeps it as a flat file. Last week's narrative is optional and is there for comparison. Claude reads from this folder and saves the finished narrative and chart images into it.

Her prompt tells Claude to segment by "plan, platform, and signup source" until it has isolated the driver. Listing those segments gives Claude an order in which to search, so the write-up identifies the one segment responsible for most of the move and avoids a grid of every possible cut.

Two additions improve the draft. She drops a write-up she admires into the folder, and Claude follows its structure and voice. She also appends "flag anything you're not confident about", which tells her where to look first when she reviews.

After giving feedback on the draft, she wants those standards kept. The `/metrics-review` skill from the Product Management plugin is a starting point that she can customize, or she can save this task as her own skill:

```text
Make what we've done in this task so far into a skill, or edit the /metrics-review skill with my feedback.
```

A few minutes of conversation is enough for the skill to run with her standards from then on.